The security-guidance plugin for Claude Code makes Claude review its own code changes for common vulnerabilities while it works. Issues such as injection, unsafe deserialization, and unsafe DOM APIs are caught and fixed in the same session in which Claude wrote them, before the code reaches a pull request. After installation the plugin runs automatically. The result is that less security review falls to the human reviewers downstream.